**Q: Why would Claude Platform on AWS get new API features without a wait? Doesn't someone have to port each one?**

Usually nobody does. Anthropic operates both Claude Platform on AWS and the first-party Claude API, and the AWS offering uses Claude API endpoints directly. As a result, most new features and beta headers become available without a separate integration step.

The platform has full feature parity with the first-party API, except for its documented feature limitations. Parity covers:

- all tool use capabilities
- the code execution tool, which runs code in Anthropic's managed sandbox
- SSE streaming for real-time responses
- batch processing for high-throughput workloads
- the Files API for uploading files and referencing them across requests

Because "most" isn't "all", check the feature limitations before depending on a specific capability.